**Fetch prompts persist after a sandbox change in Claude Code**

Suppose you added a site to Claude Code's sandbox configuration and are still asked for permission each time Claude fetches a page from it. The missing piece is an allow rule for the web-page tool itself, such as `WebFetch(domain:example.com)` in the `allow` list of your permission settings. Prompts keep coming until that rule exists, because WebFetch approval isn't granted by the sandbox's `allowedDomains` list.